Error 4733, "Invalid authorization code", is one of the Zoom OAuth errors listed in the token lifecycle guide of the partner-built Zoom plugin's OAuth skill, published in Anthropic's knowledge-work-plugins GitHub repository. An authorization code is the temporary code an app exchanges for an access token. The guide gives two meanings for 4733: the code expired at the end of its 5-minute lifetime, or it was already used. In both cases the listed action is that the user must re-authorize.